The `start.sh` terminal in the NVIDIA OpenShell quickstart for Claude Managed Agents follows a set pattern during a healthy session. It prints a `(creating)` line, then one `dispatched tool` line per tool call. Roughly a minute after the tool calls stop, the worker prints `session idle after end_turn; stopping`, and `on-work.sh`, the script run for each work item, stops the sandbox. A single `stream disconnected; reconnecting` warning near the ten-second mark is expected. OpenShell reloads its settings about ten seconds after each start and closes open connections, logging a `DENIED ... L7 tunnel closed ... because policy changed` line that is not a refusal.